Luca handles partner relations for a small analytics firm whose connector is published in the Claude connector directory. He needs a change to the listing that none of the available fields cover, and he also has a problem he wants to raise with someone at Anthropic.

For both needs, connector authors email `mcp-review@anthropic.com`. The address handles other listing edits and escalations.

Before writing, Luca confirms that the dashboard at claude.ai/directory/manage can't do the job. Listing metadata, company details, and the display name are edited on the submission detail page. Sign-in changes go through **Connection & authentication** on that page, and upload and download hosts are managed under **File hosts** on the **Settings** tab. The URL slug is permanent after publication. His request is none of these, so he sends the email and describes the change he needs.